**How to compare legacy and new outputs in the code-modernization plugin**

These steps are what the `modernize-transform` command of the code-modernization plugin for Claude Code has Claude do in addition to running tests. They apply only when the legacy code can run locally. `$system` stands for the system being modernized.

1. **Run both systems on the same inputs.** Save the legacy outputs under `analysis/$system/equivalence/legacy/` and the new outputs under `analysis/$system/equivalence/new/`.

2. **List the pairs.** Each legacy and new output pair goes into `analysis/$system/equivalence/cases.json`. Paths are written relative to that folder, and the schema is at the top of `scripts/compare.py`.

3. **Run the comparison script.**

```
python3 "${CLAUDE_PLUGIN_ROOT}/scripts/compare.py" analysis/$system/equivalence/cases.json --out analysis/$system/EQUIVALENCE.json
```

   Whether two outputs count as the same or different is settled by this script. Claude's judgment does not decide it.

4. **Mask sparingly.** Only fields that legitimately vary, such as timestamps and generated ids, may be masked, and Claude says what each mask hides.

5. **Use a tolerance for floating-point printing differences.** Another compiler or math library may print a floating-point number slightly differently. A mask is the wrong tool for that. The case instead gets a `tolerance`, either `rel` or `abs`, together with a `why`. Numbers written with a decimal point or exponent are then compared within the tolerance, every other byte is compared exactly, and the tolerance is listed in the result.

6. **Leave acceptance to a person.** A difference that is accepted is recorded with a reason in the case's `approvedDifference`, and only a person accepts it.